On Monday morning, Helen, who handles operations for a market research shop, is asked by her manager how much the company's software agent is allowed to spend in a single purchase and over a whole month. The agent pays from a Circle agent wallet holding USDC, a stablecoin, and Helen does not remember the figures.

The agent-wallet-policy skill in the Circle Skills plugin for Claude exists for this question. It views the spending policy on a Circle agent wallet through the `circle` CLI, Circle's command-line tool. The policy shows four USDC caps: per-transaction, daily, weekly and monthly. The skill's description says to use it when the user wants to inspect current limits, which is what Helen needs. The per-transaction and monthly caps answer her manager directly.